**When `tool_use_result` is a list**

Python Agent SDK code that assumes `tool_use_result` is always a dict has an exception to handle. For the tool that lists MCP resources, the value is a `list` with one item for every resource. Each item names the providing server (`server`), identifies the resource (`uri`, `name`), and may add a MIME type (`mimeType`) and a `description`. The tool with this list-shaped result is `ListMcpResourcesTool`.

```python
# One item of the list
{
    "server": str,  # Server that provides this resource
    "uri": str,
    "name": str,
    "mimeType": str | None,
    "description": str | None,
}
```